**I assumed `/v1/organizations/analytics/usage` gives daily buckets by default, but I got one line per model. Did I break something?**

That is the expected result. Claude Platform's Usage and Cost Analytics API (beta) returns rows, and `time_bucket_width`, the parameter that divides the range into time slices, has no default value. Leave it out and you get a single row for each combination of `group_by[]` values, covering the entire range. Grouped by `model` alone, that means one row per model.

For daily figures, set `time_bucket_width=1d`; the other accepted widths are `1h` and `1m`. Once you set a width, `ending_at` becomes required, so send it alongside `starting_at`. The same behavior applies to `/v1/organizations/analytics/cost`.